**Why a reshaped request for Claude Opus 4.7 causes no prefix trouble**

Stripping system messages and moving their content into the top-level system prompt and tools looks like the kind of edit that invalidates thinking blocks. For a request to a model without preserved thinking, such as Claude Opus 4.7, it is safe on the Claude API. The reason is that the prefix check ignores those models and their blocks. The edits must stay temporary, confined to that request and kept out of the stored history.